# Briefing: safeguards in the lead-finder skill's output template

**Subject.** The lead-finder skill, part of Anthropic's Small Business plugin in the anthropics/knowledge-work-plugins repository, builds prospect lists for a business owner. Its output template names two kinds of damage that are slow to repair, a bad CRM import and a spam-flagged domain, and gives Claude rules for each.

**Sequence.** Writing to the CRM (the owner's customer relationship management system) comes last. Claude delivers a chat summary, then an XLSX spreadsheet, and creates CRM records only once the owner approves.

**Approval.** The write needs an explicit yes, and the request must first state exactly what will happen. The template's sample message uses HubSpot:

```
Ready to add to HubSpot: 47 companies and 39 contacts, tagged
"prospect-list-2026-07". Nothing existing gets modified. Say go and I'll create them.
```

That message counts the companies and contacts, names the tag, and confirms that existing records stay untouched. Two reasons are given: unwinding a bad bulk import takes hours, and the owner cannot preview the import themselves.

**A declined write.** When the owner says no, the XLSX file is the deliverable. In the template's words, "That is a complete outcome, not a partial one."

**Email risk.** Some email addresses on a list are inferred, meaning constructed from a pattern such as a standard email format. According to the template, mailing such addresses at volume is how a domain comes to be flagged as spam, and the harm lasts months and also hits the email the owner sends to real customers. Those contacts are marked as inferred so that the outreach step can treat them differently.